An Enterprise Admin API key is the credential that a program uses to manage a Claude Enterprise organization, the kind administered in claude.ai. The Admin API takes it, and so does the Compliance API. It is also the key for every other API listed on the Enterprise Admin API key scopes page. What a particular key reaches depends on the scopes it holds.